A clean exit from a hand-managed C# tool loop relies on a guard at the top of the loop body. The guard skips any response whose stop reason is not `tool_use` or that has no tool use block, leaving state unchanged. It applies to the Claude API's beta tool runner in the C# SDK, created by `client.Beta.Messages.ToolRunner(...)` from three arguments in order: a `MessageCreateParams` (`Model`, `MaxTokens`, `Messages`), a tool list like `[getWeatherTool]`, and `maxIterations: 10`.

```csharp
await foreach (var message in runner)
{
    var toolUseBlock = message
        .Content.Select(block => block.TryPickToolUse(out var toolUse) ? toolUse : null)
        .FirstOrDefault(toolUse => toolUse is not null);

    if (message.StopReason != "tool_use" || toolUseBlock is null)
    {
        continue;
    }
}
```